# File map of the road trip planner quickstart

The road trip planner lives at `managed-agents/roadtrip-planner` in anthropics/claude-quickstarts. It is a Next.js chat on a Claude Managed Agent session. The entries below describe what its main files hold.

**`src/lib/use-managed-agent-session.ts`** is the client runtime: one EventSource, the SDK accumulator, and the habit of re-syncing on connect. The accumulator's snapshot is built from previews, early stream output that counts as speculative. It retires once the buffered `agent.message` carrying the same id reaches the log, and it is discarded on an errored `span.model_request_end`. An `event_delta` left orphaned by attaching mid-generation is dropped.

**`agents/setup.sh`** provisions the app and sets each credential's `injection_location`.

**`agents/roadtrip-planner.md`** contains the planner prompt and the `multiagent` roster, which names `agents/plan-reviewer.md` by path.

**`src/lib/models.ts`** is the one list shared by the header's model picker and the server's check of the `model` override. The picker shows `session.agent.model` as returned by the API, never client state, so that an override appears as the resolved snapshot.

**`src/lib/resources.ts`** reads resource IDs from `claude-lock.json`. Each added resource needs one more getter here.

**`agents/teardown.sh`** holds `archive` lines, and an added resource needs one more.

**`agents/`, `environments/`, `vaults/`, `memory_stores/`** are the directories where a new resource's file goes. The `ant apply` line names the first three, so `memory_stores/` has to be added to that line when it is used.